Dana, an office manager, has three chores on Friday: condense long meeting notes into a paragraph, turn a messy contact list into tidy columns, and write a plain explanation of compound interest for a staff handout. She wonders which of them she can hand to Claude.

All three fall in what Claude Academy's AI Capabilities and Limitations course calls the capability zone of Next Token Prediction, the mechanism by which generative AI writes word by word from what usually follows what. The capability zone holds tasks that resemble patterns a model has met many times, and summarizing, reformatting and explaining common concepts are the standard examples. Output for such tasks tends to be smooth, confident and largely accurate. Largely accurate still leaves room for errors, so Dana spot-checks the content of each result before sending it.